**Q: I want our triage agent to have different permissions on our ticketing MCP server than our reporting agent. Both run on self-hosted Claude Managed Agents. Is there a built-in way to tell them apart?**

Agent identity does this. Your self-hosted Claude Managed Agents server signs a short-lived JSON Web Token (JWT) that names the agent and sends it along with that agent's MCP calls. The receiver, meaning the MCP server or gateway that gets the call, checks the token against public keys that you publish. It can then grant the triage agent and the reporting agent separate access.

Order matters during rollout. Set up the ticketing server to accept an agent's tokens before that agent begins sending them. If the agent starts first, its calls can fail.